**Q: I'd like to give our Operations Command Center a friendlier name. Renaming it won't confuse Claude for Manufacturing, will it?**

A: It can. The plugin's fallback lookup matches the dashboard's fixed title exactly, so a renamed artifact breaks that lookup. If the URL stored on the Open work page is also lost, the next run finds nothing and creates a second dashboard. The live-dashboard rules tell the skill to say so whenever it creates a dashboard on any run other than the first, with wording like this: "No dashboard titled 'Fairview: Operations Command Center' was found, so a new one was created. If you renamed the old one, its history is still there; rename it back and delete this one."